`find_standards_progression_from_standard` is a Learning Commons Knowledge Graph call that the k12-check-for-understanding skill (anthropics/k12-teacher-skills) requires twice, once in each direction:

```
find_standards_progression_from_standard(caseIdentifierUUID, direction="backward")
find_standards_progression_from_standard(caseIdentifierUUID, direction="forward")
```

The first argument is the identifier of the resolved standard. The results carry the coherence map. According to the skill, that map, not the list of codes, grounds every prior-grade versus on-grade route.